**Q: While a subagent works through the Agent tool, is there any sign of life I can show in my UI? And if I'm displaying a "retrying" badge, should that signal remove it? I use the Claude Agent SDK for TypeScript.**

Since version 0.3.257 there is. That release of the Claude Agent SDK for TypeScript changed Agent tool calls to emit the periodic `tool_progress` heartbeat, as other long-running tools do. You can recognize these frames by `heartbeat: true`.

As for the badge, leave it in place. Heartbeat frames never clear a `subagent_retry` indicator, so a frame with `heartbeat: true` should not be read as the end of a retry.